**The compartment list works as an allowlist**

`kms:EncryptionContext:anthropic:compartment_uuid` holds the list of permitted workspaces in a workspace-limited AWS KMS key policy for Anthropic's customer-managed encryption keys (CMEK). Each entry is a compartment ID, which identifies a workspace. After the condition is in place, a workspace absent from the list can't use the key. The list therefore has to contain the compartment ID of every workspace that uses the key.